A pull request for a barbecue-recipe chatbot changes one line: it edits the location in the Claude client's settings, with the comment "run the model in the US". The reviewer has to decide whether that achieves what the comment says.

It doesn't. On Claude Models on Google Cloud (Anthropic managed), the location setting, read from `ANTHROPIC_GOOGLE_CLOUD_LOCATION` or the `ant` CLI's `--google-cloud-location` flag, is separate from where inference runs. It defaults to `global` and should be left there.

The control for US-only inference belongs to the request. Set `inference_geo: "us"` on each request that must be processed in the US. The reviewer asks the author to revert the location change and add `inference_geo: "us"` to every call the chatbot makes to the Messages API.